After a migration's rulebook, inventory and dependency map are signed off, the rulebook still has not met real code. Testing it is the job of Step 2 in Anthropic's Claude Code Migration Kit, and the step cannot begin until RULEBOOK.md and the inventory are committed. The prompt that drives it is called "Stress-test the rules" and lives at `prompts/03-stress-test.md` in the GitHub repository anthropics/code-migration-kit-with-claude-code.